**Q: I archived a session, paused the agent, and watched it reach `paused`, but that session's pod is still up. Bug in self-hosted Claude Managed Agents?**

That's a known case. A sandbox can go on running after its agent reaches `paused` in three situations:

- The sandbox's session is terminated, archived, or deleted. This is the one you hit.
- The worker for the sandbox lost contact with the server.
- The sandbox's work item was force-stopped, which code running inside the sandbox is able to do.

The `paused` status reflects only what the server has recorded about the agent's own sessions. Check which containers or pods are still up, and stop any sandbox you suspect before unpausing, since one that still runs can regain Git and gateway access.